**One failure branch, an endless loop**

At a veterinary clinic chain, a Python workflow copies transcripts into an internal wiki. Every token failure triggers the same step: reload the saved token and resend. One run loops all night.

The Claude Compliance API's messages endpoint for local sessions (those run on users' machines), `GET /v1/compliance/apps/sessions/local/{session_id}/messages`, has two cursor errors. Both are 400 `invalid_request_error`, so status and type cannot separate them, but their messages differ:

```text
The page parameter is not a valid cursor for this request.
```

Here, resend the previous response's `next_page` value, unmodified, to the endpoint and session that issued it.

```text
The page cursor has expired. Restart the walk without a page parameter; results will reflect the current retention boundary.
```

Here, resending cannot help. Drop `page` and begin again; messages that have since aged out of retention will be absent. Message wording might change over time.